**The 7-day registry cache**

Once more than 7 days have passed, or whenever a refresh is requested, the locally saved index of community legal skills in `references/registry-cache.json` is refreshed. Keeping that index on hand is what makes browsing the watched skill registries fast. The file and its refresh rule belong to `registry-browser`, the search skill of the Legal Builder Hub plugin in Anthropic's GitHub repository anthropics/claude-for-legal.